Code execution is marked "No" for legacy zero data retention (Legacy ZDR) in the Claude API's feature eligibility table, so Legacy ZDR does not cover it. The feature does run through `/v1/messages`, and Legacy ZDR does apply to the Messages API, but only for features that the table lists as eligible. Every feature carrying a "No" is excluded in the same way, even when its requests go to that endpoint.